Late on a release afternoon, Imani, a build engineer, has a long script running in the background of her Claude Code session. It prints a line each time a stage completes, and she wonders whether the terminal coding agent has any means of receiving those events as they occur.

It does as of version 2.1.98. That release of Claude Code added the Monitor tool, whose purpose is streaming events from background scripts. A background script is one that keeps running while the session carries on with other work, and streaming means its events are delivered as they are produced. For Imani, the practical requirement is the version: the Monitor tool first appears in the Claude Code changelog under 2.1.98, so an older installation needs updating before she can rely on it.